**Key from a different workspace: same organization or not?**

*Our Managed Agents session runs in one workspace, and the sandbox script uses a key from a sibling workspace. How do the limited networking restrictions classify that?*

It counts as a key from the session's organization. For the Claude API restrictions on `limited`-networking cloud sandboxes in Claude Managed Agents (beta, header `managed-agents-2026-04-01`), "the session's organization" means the organization that runs the session, with all of its workspaces included. "Another organization" means any other Claude organization, even a second one that your own company owns. Access tokens and API keys from your trusted organizations don't count as another organization's, except when a call triggers a Claude Code routine. Your sibling-workspace key can still fail on calls that are rejected for every key, such as deleting a memory store.